**Q: Our real Claude API traffic hardly ever includes thinking, and the `drop_block` replay came back clean. How should I write that up? Pass?**

Report it as a finding about exposure. Preserved thinking, on models such as Claude Fable 5.1, checks replayed thinking blocks against the system prompt, tools and messages that came before them, and `drop_block` mode drops the ones that no longer match. If production carries little thinking, your traffic rarely meets that check. Say so plainly in the report.

Low exposure is not a pass for the harness, since the clean run didn't establish that your code leaves earlier turns untouched. To test that, make a dedicated capture whose assistant turns do hold thinking, and replay it.